To test a release, a ski-rental chatbot team copies live conversations from its production Claude account and replays them under a separate, unlinked staging account. The replays succeed but lack the earlier reasoning.

Preserved thinking ties some thinking blocks (stored model reasoning) to an account. Blocks from Claude Sonnet 5.5, Claude Haiku 5.5, Claude Fable 5.2, Claude Mythos 5.2, Claude Opus 5.6 and Claude Sonnet 5.6 work only in the producing account or one linked to it. This has not yet been observed directly for the two 5.6 models.

For Claude Haiku 5.5, Claude Fable 5.2 and Claude Mythos 5.2, the reported reason on the Claude API and, where offered, Google Cloud Vertex AI is `organization_binding_mismatch`. With the beta header on, a dropped Claude Haiku 5.5 block appears as:

```
{"type": "thinking_dropped", "reason": "organization_binding_mismatch", "path": ...}
```

Replays that need the reasoning belong in the producing account or a linked one.